Reasoning through the application, verifying each rule by research, reaching the conclusion and talking the case over with the professor all remain the clinic student's work when `/legal-clinic:memo` is used. The memo's Conclusion is deliberately left empty, its rule statements are marked unverified, and its strategic open questions only set the agenda for the meeting with the professor. These limits appear under "What this skill does NOT do" in the memo skill of the legal-clinic plugin, in Anthropic's claude-for-legal GitHub repository.